**The citation `enabled` flag in the Claude beta Messages API**

A single true-or-false field called `enabled` appears in two citation configuration objects of the Claude beta Messages API, and they declare it differently. In one of them the boolean is optional, and that object is `BetaCitationsConfigParam`. In the other it carries a default of false, and that object is `BetaCitationConfig`. Either one with the flag set to true looks like this:

```json
{
  "enabled": true
}
```